A water utility's leak analysis has just finished, minutes after the assistant on `claude-opus-5-6` requested it. The application had answered that request at once with a `tool_result` marked `status: "running"`. Now the developer needs to know where the findings belong.

For async tools on the Claude Messages API, that depends on Claude's previous response:

- **It called `wait`:** send a result for `wait` together with the findings.
- **It called other tools:** answer those as usual and put the findings in the next message that you send.
- **It ended its turn:** send the findings in a new `user` message.

The first case looks like this, where `toolu_02` is the `wait` call and `toolu_01` the analysis:

```json
{ "role": "user", "content": [
  { "type": "tool_result", "tool_use_id": "toolu_02", "content": "A result arrived." },
  { "type": "tool_result", "tool_use_id": "toolu_01", "content": "Probable leak in zone 7." }
] }
```